**Q: Who speaks in Anthropic's webinar about Sentry and Claude Code?**

The on-demand webinar "Building with MCP and Claude Code: Sentry's 0 to 1 Story," hosted on claude.com, has three featured speakers. David Cramer, CPO and Co-founder of Sentry, represents the customer side. Two Anthropic staff members join him: Jeremy Hadfield from Applied AI and Ilana Nathans from the GTM team. Together they share real-world implementation stories and practical strategies for working with Claude Code and MCP, which stands for Model Context Protocol.